# Transport rules for enterprise-managed authorization

Enterprise-managed authorization (`oauth.enterpriseManaged`) in the MCP Inspector, the flow that signs you in at an enterprise identity provider and redeems the resulting ID-JAG credential at a resource authorization server, puts two transport rules on every token request. First, the token endpoint must be `https` or the request is refused, with one exception: a loopback host may use `http`. Second, a redirect is followed only when it stays on the token endpoint's own origin.